During a demo of a screenplay-feedback tool, a film producer interrupts the developer: "If we paste our unreleased scripts in here, does the next Claude learn from them?" The developer's company uses Claude Platform as an enterprise customer and wants an accurate one-line reply.

The reply is that Anthropic does not train Claude models on enterprise data without explicit permission. The condition belongs in the sentence, because explicit permission is the stated exception.

Training is a different question from storage, and the developer keeps the two apart. On Anthropic-managed storage, Anthropic stores encrypted copies of a workspace's prompts and responses. With Enterprise Frontier Safeguards (EFS), a beta Zero Data Retention (ZDR) offering for eligible organizations, Anthropic doesn't retain the prompts and responses that EFS covers, and Sealed Safety Data is written to customer-owned storage.